**We acquired a startup and inherited its Google Cloud project. The Verification Portal rejects it when I try to link it for Claude user profiles. What's going on?**

One cause to consider is an existing link. Each project that sends user profile IDs to Claude Models on Google Cloud (Google managed) has to be linked to the Anthropic organization that creates those profiles, and the Verification Portal refuses a project, or an AWS account for Amazon Bedrock, that's already linked to another organization. If the startup linked it to its own organization, you can't unlink it yourself. Contact your Anthropic account team to move the link. The portal also limits how many accounts or projects you can link, and the same team handles requests to link more.